**Finding and stopping a scheduled task, loop wakeup, goal or fork in Claude Code**

To stop a `/loop` wakeup, a scheduled task of the current session, the goal, or a fork of the current conversation, a Claude Code user can select it in a list and press x, which asks before stopping it. That list is `/tasks`, and these entries were added to it in Claude Code 2.1.329 on November 19, 2026. From that release, one combined number for shells, monitors, MCP calls, agents, workflows and scheduled tasks appeared both in the footer's background count and in the header of `/tasks`.